A wrong domain gets past the setup component of a Claude Enterprise MCP tunnel stack unnoticed, so someone has to catch it by comparison. The reference values are on the tunnel's page in claude.ai: a **Tunnel ID** starting with `tnl_` and a **Domain** in the style of `abc123.tunnel.anthropic.com`. An Owner holds both against what the engineer entered, looking in `.env` for a Docker Compose deployment or in `values.yaml` for a Helm deployment.